**Anatomy of a streamed tool call in the Claude Messages API**

A streamed Messages API response is a series of server-sent events, and its content is divided into blocks. Every block has an `index` and begins with its own `content_block_start` event. When Claude uses a tool, one response can hold more than one block. In an example weather request to `claude-opus-5`, block 0 is `text` ("Okay, let's check the weather for San Francisco, CA:") and block 1 is the `tool_use` block that represents the call.

The opening event of the `tool_use` block identifies the call but contains none of its arguments:

```sse
event: content_block_start
data: {"type":"content_block_start","index":1,"content_block":{"type":"tool_use","id":"toolu_01T1x1fJ34qAmk2tNTrN7Up6","name":"get_weather","input":{}}}
```

The `id` and the tool `name` are known at this point, while `input` is an empty object. The arguments follow in `content_block_delta` events whose delta type is `input_json_delta`. Each one holds a `partial_json` string, which is a fragment of JSON text. A fragment may be empty, and it may break in the middle of a word:

```sse
event: content_block_delta
data: {"type":"content_block_delta","index":1,"delta":{"type":"input_json_delta","partial_json":" Francisc"}}
```

Concatenated in order, the fragments of this call produce `{"location": "San Francisco, CA"}`.

The reason the response ended comes near the close of the stream. The first event, `message_start`, shows `stop_reason` as `null`. After the blocks, `message_delta` supplies the real value and the output token count, and `message_stop` ends the stream:

```sse
event: message_delta
data: {"type":"message_delta","delta":{"stop_reason":"tool_use","stop_sequence":null},"usage":{"output_tokens":89}}

event: message_stop
data: {"type":"message_stop"}
```